Grace writes the onboarding script for new hires at a robotics firm. To give each person the team's Claude Code plugin, the script runs two commands: `claude plugin marketplace add` to register the marketplace, which is the place the plugin is installed from, and then `claude plugin install`. People who copy only the second command miss the marketplace.

One command can now cover both steps. Claude Code 2.1.292 (October 6, 2026) added `--marketplace <source>` to `claude plugin install`. With the flag, the command adds the marketplace if needed and then installs the plugin from it. Grace appends `--marketplace <source>` to her install line, with the team's marketplace as the source, and drops the separate step. The flag is no way around policy: the marketplace is added under the same policy checks as `claude plugin marketplace add`.